Claude Code and Computer Use both appear as lesson subjects in "Claude with Amazon Bedrock", a Claude Academy course. Learners see Claude Code in action and study how to parallelize it, along with enhancements using Model Context Protocol (MCP) servers and automated debugging. They also study Computer Use, how it works and the qualities of agents. The course groups these lessons in its "Agents" module.